**I assumed recruiting participants has to happen separately and the Remesh connector for Claude has nothing for audiences. Is that so?**

That assumption is mistaken. The Remesh connector's tool list in the Claude marketplace includes two audience tools, `estimate_audience_count` and `apply_recruit_audience`. Recruiting is also named in the connector's description: its design-and-launch capabilities include recruiting targeted audiences, along with turning a research objective into a discussion guide, building and refining questions, and scheduling conversations. Remesh is a research platform for structured conversations with hundreds of real participants at once, so finding the audience is one stage of the research loop that the connector is meant to cover. A Remesh subscription is required to use it.